**tres-import-contacts and openpyxl**

tres-import-contacts, a skill in the TRES Finance plugin for Claude Code, tells Claude to read XLSX contact files with Python and the pinned library version `openpyxl==3.1.5`. If the library is missing, Claude is instructed to stop and show the user the message "openpyxl is not installed. Please run:" followed by this command:

```
python3 -m venv .venv && .venv/bin/pip install openpyxl==3.1.5
```